**Decision guide: does the Nutshell CRM listing fit your work in Claude?**

The Claude marketplace includes a listing called Nutshell CRM, which connects Claude to an account in Nutshell's customer relationship management (CRM) system. Four questions help in judging whether it suits a given job.

**1. Are your sales records in Nutshell?** The connection runs between Claude and the user's Nutshell account, so it is relevant to people whose CRM data is kept there.

**2. Do you want to reach those records from a conversation?** The stated purpose is to let a user stay in chat while reviewing deal timelines, pulling sales reports, or searching for companies, contacts and leads.

**3. Does your task resemble the ones the listing describes?** According to the listing, once the account is connected a user can track leads, look up contacts, put questions about the pipeline of deals in progress, and bring sales insights to the surface. It names call preparation, deal status checks and team performance reviews as uses. A salesperson looking up a contact before a call matches the first of these, and a manager reviewing the team's results matches the third.

**4. Have you looked at the tool list?** Tools are the named operations that the connection offers Claude. Nutshell CRM has 11 of them, which the listing shows in alphabetical order:

1. `fetch`
2. `get_entity_custom_fields`
3. `get_individual_entities`
4. `get_user`
5. `nutshell_events`
6. `nutshell_leads_report`
7. `nutshell_list_entity`
8. `nutshell_list_entity_field_info`
9. `nutshell_list_entity_from_saved_filter`
10. `nutshell_saved_filter`
11. `search`

Anyone who answers yes to the first three questions can start from the "Add to Claude" link on the Nutshell CRM marketplace page, which opens in a new tab.